**Three minutes of silence for one colleague, five for another**

Bram and Yuki share an office network that sometimes drops connections mid-reply. Bram's Claude Code gives up after three minutes of total silence. Yuki's would wait five, and they suspect one setup is broken.

Both match the defaults of the byte-level watchdog, which aborts a stream when no bytes arrive on the wire, including SSE keep-alive pings. Its timeout depends on the connection:

- **180 seconds** on the direct Anthropic API, which Bram uses.
- **300 seconds** on Claude Platform on AWS, on Amazon Bedrock, in a Claude apps gateway session, and through a custom `ANTHROPIC_BASE_URL`, which Yuki uses.

On Bedrock the watchdog is opt-in with `CLAUDE_ENABLE_BYTE_WATCHDOG_BEDROCK=1`. To change only this watchdog's timeout and leave the event-level one alone, they can set `CLAUDE_BYTE_STREAM_IDLE_TIMEOUT_MS`, which is clamped to between 10 seconds and 30 minutes.